**Got a 400 from the Claude API saying a block "cannot be modified". Is this the usual prefix mismatch?**

No, it is a separate error, `thinking_modified`. The prefix check in preserved thinking looks at the conversation before a thinking block. This 400 concerns the block itself: the text you replayed differs from what the API returned.

Truncating, summarizing or re-wrapping the text all cause it, as does a store that trims or reformats what it saves. The request-diff script `prefix_diff.py` flags the spot with `! the thinking text of the block in messages[i] differs`.

Store thinking blocks byte for byte and replay them the same way, with no cleanup step between the response and the next request.